A web app holding a Zoom access token should place it in a cookie set with `httpOnly: true`, `secure: true`, `sameSite: 'strict'` and `maxAge: 3600000`, and any token kept at rest should be encrypted. Two patterns are marked as bad: browser `localStorage` and log output.

```javascript
localStorage.setItem('zoom_token', token); // BAD
console.log('Token:', accessToken); // BAD
```

These recommendations and warnings are the token storage best practices in the Zoom plugin's authentication guide, which sits in Anthropic's knowledge-work-plugins repository.